`WatchSandbox` and `GetSandboxLogs` are NVIDIA OpenShell calls that return a sandbox's log lines. The openshell-policy project in anthropics/claude-quickstarts found that on OpenShell 0.1.2, for a sandbox with network activity, they delivered OCSF events as `SandboxLogLine`s with `level: "OCSF"` and only shorthand text in `message`, for example:

```
NET:OPEN [INFO] ALLOWED /usr/bin/curl(0) -> example.com:443 [policy:r engine:opa]
```

The `fields` map, documented as "structured key-value fields from the tracing event", was empty on every line.